**Giving Cowork to everyone or to particular teams**

Enabling Cowork for only some teams is possible on Claude Enterprise plans through groups and custom roles. Turning it on or off for everyone at once works on both Team and Enterprise plans when members see **Chat** and **Cowork** separately. That organization-wide change requires the Owner or Primary Owner role and is made on the **Organization settings > Cowork** page, where the toggle under **Cowork** is labeled **Enable for your organization**.